**Q: So once my Cardputer-Adv is plugged in, the cwc-makers setup is completely hands-off, right? I never touch the device?**

Not quite. Onboarding with the cwc-makers plugin for Claude Code includes one physical step: pressing the download-mode button on the back of the M5Stack Cardputer-Adv. Claude walks you through that button press as part of `/maker-setup`, the slash command that runs onboarding.

Claude does the rest after you connect the device over USB-C and type the command. It clones `moremas/build-with-claude`, detects the device, flashes the UIFlow 2.0 firmware and installs the Claude Buddy + Hello + Snake app bundle.